**Q: Before I create a Claude deployment on Microsoft Foundry, does the deployment type affect what I can do with PDFs?**

It affects one thing: whether you can reference a PDF by `file_id`. A `file_id` is the identifier you get after uploading a file with the Files API, and on Microsoft Foundry a source of that kind needs a Hosted on Anthropic deployment. In Python, where `file_upload` is the result of `client.files.upload(...)`, such a block looks like this:

```python
{
    "type": "document",
    "source": {"type": "file", "file_id": file_upload.id},
}
```

If you plan to upload documents once and reuse them this way, choose Hosted on Anthropic. PDF support itself is available on Microsoft Foundry for all Claude models through the Messages API.